A controller signs the daily report of mismatches between the general ledger and the subledger. Some of the inputs come from outside firms, so he wants to know whether anything double-checks a reported mismatch before it appears on the page he signs.

The GL Reconciler managed-agent template in Anthropic's anthropics/financial-services repository includes such a check. A component called the `critic` independently re-verifies each break, meaning each ledger mismatch, against trusted sources. The order matters: this happens before the orchestrator hands the set of breaks to the `resolver`, the tier that writes the exception report to `./out/`. Because the agent reads counterparty and custodian statements that may carry adversarial instructions, the `critic` checks against trusted sources. The report still goes to the controller for sign-off.